# Code Review: A Host's Request Log for the MCP Skills Extension

The host under review connects to a server that declared the Skills extension with an empty object, `"io.modelcontextprotocol/skills": {}`. Skills are directories with a `SKILL.md` file, and each entry's manifest lists file URIs, digests and sizes. The log shows methods and URIs only:

```text
1. skills/list
2. resources/read            skill://code-review/SKILL.md
3. resources/directory/read  skill://code-review/references/
4. (user is asked for approval and denies it)
5. (SKILL.md text is placed in model context)
```

**Line 2 fetches too early.** Hosts MUST NOT retrieve files ahead of need, whether on connection, listing or approval. Approval binds to the manifest, so the prompt in line 4 needs no file contents.

**Line 3 is not permitted.** `resources/directory/read` is optional, and clients MUST NOT call it unless the server declares `directoryRead: true`. An empty extension object means no directory reading.

**Line 3 also has a malformed URI.** Directory URIs carry no trailing slash, so the value should be `skill://code-review/references`. On servers that allow the call, the code should expect direct children only, follow `nextCursor` by sending `cursor`, and issue a new request for each `inode/directory` child it wants to enter.

**Line 5 ignores the denial.** If lookup fails, approval is denied or verification fails, the host neither loads nor uses the content.

**Expected order.** After the model or user selects a skill by server and URI, the host reuses the `skills/list` entry or calls `skills/get`, and it retains that entry. It obtains any required approval for the skill and manifest, reads `SKILL.md`, and verifies byte size, digest and frontmatter. The verified instructions then go to the model with their server origin.